**Before and after: three changes for long or automated Claude Code runs**

Long runs depend on what happens to conversation context, fetched content and leftover processes. Releases 2.1.101 and 2.1.105 of Claude Code each touched that ground.

**Fetched pages (2.1.105, April 13, 2026).**
*Before:* the `WebFetch` tool has a content budget, and a page heavy with CSS could use it up before the real text was reached.
*After:* `WebFetch` removed what was inside `<style>` and `<script>` tags, leaving the budget for the text.

**Compaction (2.1.105, April 13, 2026).**
*The change:* PreCompact hook support was added, and a hook could block compaction. Exit code 2 was one way to signal the block. Returning the following object was the other:

```json
{"decision":"block"}
```

**SDK cleanup (2.1.101, April 10, 2026).**
*The change:* the SDK's `query()` was improved to clean up its subprocess and its temp files in two consumer patterns from JavaScript and TypeScript. One was `await using`. The other was a `break` out of a `for await` loop:

```typescript
for await (const message of query(/* ... */)) {
  break; // subprocess and temp files are cleaned up
}
```

A program that reads documentation pages, guards compaction with a hook and stops consuming messages early needs 2.1.105 or later to have all three changes. Check the installed version with `claude --version`.